**Q: Designing our onboarding flow. At which step should the backend create a customer's user profile if inference runs on Claude Models on Google Cloud (Google managed)?**

Do it at sign-up. User profiles for this platform are created in an organization elsewhere (on the Claude API, or on Claude Platform on AWS), and a new one can take a minute or more to reach Claude Models on Google Cloud (Google managed). Creating the profile immediately before the customer's first request leaves no room for that delay. Registering it when the end customer signs up gives it time to arrive, and you then send the stored ID in the `anthropic-user-profile-id` header on their requests.